**Our service runs on Claude Opus 5, and a teammate told me fast mode is open to anyone who sets one parameter. Is that right?**

Not for Claude Opus 5. Fast mode, the premium-priced option that delivers up to 2.5x higher output tokens per second, is in research preview on that model. To get access, contact your account manager.

The research preview covers both the Messages API and Managed Agents on the Claude API. Messages API requests to Claude Opus 5 also need the `fast-mode-2026-02-01` beta header alongside `speed: "fast"`. Your teammate may be thinking of Claude Opus 5.5, where fast mode on the Claude API has available status and needs no beta header.